Claude Cowork appears in Anthropic's webinar "Secure the Advantage: A CISO's Guide to Agentic AI" as one example of how governance primitives can ship alongside the capabilities themselves. "Governance primitives" is the webinar's term for controls over agentic AI, and four are named: scoped access, network egress controls, SIEM-routed telemetry and admin-paced rollout. Anthropic says that the session is not limited to that product or to any other single one.